For creating scientific illustrations, Anthropic's Bio-Research plugin includes a BioRender MCP server, and for AI research it includes an Owkin MCP server. No alternatives are named beside either one. In the plugin's files within anthropics/knowledge-work-plugins, the first is reached through the Scientific illustration placeholder `~~scientific illustration` and the second through the AI research placeholder `~~AI research`.